**The `basic` view in List Memory Versions**

`basic` is the default value of the `view` query parameter on list operations, including the Claude API's beta List Memory Versions endpoint. A request that omits `view` therefore gets versions whose `content` is `null`. For a version that is neither redacted nor deleted, `content_sha256`, `content_size_bytes` and `path` remain populated, as in this excerpt:

```json
"content": null,
"content_sha256": "ba7936d94c84d948a2232088f78228f175df6a8353b2d5bc9228eee5794a0024",
"content_size_bytes": 28,
"path": "/preferences/formatting.md"
```